**`extended-keys` and `extkeys` for Shift+Enter in Claude Code under tmux**

The tmux `extended-keys` option and the `xterm*:extkeys` entry in `terminal-features` are what Shift+Enter needs in order to insert a newline in Claude Code inside tmux. Without them, Shift+Enter submits the prompt by default. Put both lines in `~/.tmux.conf`:

```bash
set -s extended-keys on
set -as terminal-features 'xterm*:extkeys'
```

Apply the file with `tmux source-file ~/.tmux.conf`. Then detach from tmux, attach again, and restart Claude Code.